**I've written proofs for years and always figured a more general result is a better one. If a problem asks about n=3, wouldn't the math-olympiad skill be happy to see it proved for every n?**

Not when the extra generality teaches nothing. Among the anti-patterns in `presentation_prompts.md`, the presentation guide of Anthropic's math-olympiad skill, is "unnecessary generality". The guide defines it by exactly this case: the problem asks about n=3, the proof covers all n, and the general case "adds no insight, only indices." The condition matters, because the flaw as described is a general proof that brings no added insight. The presentation agent, which tidies a proof after verification, should flag and fix it.